Once at startup and then hourly while a session stays active: that is how often Claude Code asks Anthropic's servers for an organization's centrally configured policy. The exception is a client signed in through a Claude apps gateway, whose session doesn't begin until it has fetched from the gateway itself. The policy delivered on this schedule is server-managed settings, available to Claude for Teams and Claude for Enterprise customers.